Someone on an in-house legal team who is starting the day may need a scan of legal-relevant items across sources such as email and calendar. The Legal plugin for Claude covers this with a daily brief, one of three kinds of contextual briefing that it generates, the other two being topic research and incident response. All three come from the `brief` skill, run with the `/brief` command.